**Why a sequential loop over contracts can take hours**

Consider 300 long, token-heavy contracts summarized one after another through the Claude API. If each summary takes the full minute that such a document might require, the run lasts five hours. Overlapping the requests brings a collection like this down to a reasonable timeframe. How many may run together is determined by Anthropic's rate limits, which should be checked first. The practice is to parallelize API calls to Claude.